**Q: Suppose I skip the paperwork and just type "quote 200 of this part" into Claude. We use the Claude for Manufacturing plugin, but there's no intake form for the job. What happens?**

The quote-build skill treats your request as a minimal intake. It takes the part and the quantity as you stated them. Every other field that an intake form would hold is set to null and placed on the missing register, the list of what has not been supplied. From there the skill builds from the best basis available and labels which basis that was. One rule about rates applies in this case: a placeholder rate that has been recorded counts as a set rate.